**Quick one: how do I see which Claude models a Bedrock region has, from the terminal?**

Use the AWS CLI's `list-foundation-models` command and filter by provider:

```
aws bedrock list-foundation-models --region=<region> --by-provider anthropic --query "modelSummaries[*].modelId"
```

Swap `<region>` for the region you want to check, such as `us-west-2`:

```
aws bedrock list-foundation-models --region=us-west-2 --by-provider anthropic --query "modelSummaries[*].modelId"
```

The result is the list of Claude models available in that Bedrock region. This command appeared in the recorded evaluation of the Claude Cookbook guide to retrieval augmented generation, published July 2, 2024, where both the reference answer and the generated answer gave it in exactly this form.